Delete project in the Compliance API, available to Claude Enterprise organizations, returns 409 Conflict when a project in the new projects experience has a session that blocks the delete. In that case the call deletes nothing. One example of a blocking session is the session of a thread connected to the project owner's computer.